**Q:** My Python handler for Claude Managed Agents sends a `user.tool_confirmation` before every custom tool run, to be on the safe side. A colleague says that's redundant for some calls. Which ones?

**A:** Your colleague means the calls whose `agent.custom_tool_use` event has `evaluated_permission` set to `"allow"`. Those need no confirmation event. Run the tool and send a single `user.custom_tool_result`, with `custom_tool_use_id` set to `event.id` and the output in a text content block:

```python
if event.type == "agent.custom_tool_use" and event.evaluated_permission == "allow":
    client.beta.sessions.events.send(
        session.id,
        events=[{
            "type": "user.custom_tool_result",
            "custom_tool_use_id": event.id,
            "content": [{"type": "text", "text": call_tool(event.name, event.input)}],
        }],
    )
```

`call_tool` is your own function that executes the tool. Reserve `user.tool_confirmation` for calls marked `"ask"`, and send nothing for denied calls.